A comment that one member saves on the Security posture page in claude.ai can later be replaced or deleted by a different member, and that member does not have to be an Owner. This ability comes along with permission to attest and clear attestations. Weigh it when choosing a setting in a custom role's **Security posture** row, since the one that carries it is **Can manage**.